**Q: A couple of my commands need to run outside Claude Code's sandbox. Separately, can I make Claude Code bail out if the sandbox isn't working?**

There is a key for each. The sandbox isolates Bash commands from your filesystem and network, and `sandbox.excludedCommands` names the commands that Claude Code can run outside it.

For the second need, use `sandbox.failIfUnavailable`. It makes Claude Code refuse to start when the sandbox fails its startup check. The one exception is an Anthropic-hosted environment, where that refusal doesn't apply.

Either key can go in any settings file: user (`~/.claude/settings.json`), project (`.claude/settings.json`), local (`.claude/settings.local.json`), or the managed settings your organization deploys.